Discernment is the member of the 4Ds that, in a learning context, turns the evaluation on the student's own progress. Claude Academy's AI Fluency for Students course defines it there as honestly evaluating whether one is truly learning or just along for the ride. It appears in the lesson "AI as a learning partner" next to Delegation, Description and Diligence.